# Briefing: Provisioning Zoom Users and Their Meetings

**Subject.** "User and Meeting Creation Chain" is a use-case guide in the Zoom plugin, which lives at `partner-built/zoom-plugin` in the anthropics/knowledge-work-plugins GitHub repository. It covers a provisioning pattern that it calls common: make a new Zoom user via the REST API, wait until the user is activated, then create a meeting for that user. According to the guide, getting this right depends on understanding user states and sequencing the calls properly.

**What must be in place.** The guide lists these requirements:

- a Zoom app, with Server-to-Server OAuth as the recommended option and OAuth as the alternative
- two scopes, `user:write:admin` and `meeting:write:admin`
- admin privileges on the Zoom account

**Custom workflows and single sign-on.** The request that creates a user names an action, and besides `create` and `autoCreate` there are two actions for more particular setups. With `custCreate`, the user is created without email and is activated manually, which the guide matches to custom workflows. With `ssoCreate`, the result is a single sign-on (SSO) user whose activation comes through SSO login, which the guide matches to enterprise SSO.

**What the chain delivers.** Once the user is active, the last call is `POST /users/{userId}/meetings`. Its response supplies three values for the new meeting: `meeting_id`, `join_url` and `start_url`.